**Doesn't archiving a Bedrock session thread just come back with an empty body?**

No. In the beta Managed Agents API on Amazon Bedrock, Archive Session Thread returns the thread itself as a `BetaManagedAgentsBedrockSessionThread` object, whose `type` is `"session_thread"`. Besides `type`, the object has ten fields. Three are identifiers: `id`, `session_id` and `parent_thread_id`. Three are timestamps: `created_at`, `updated_at` and `archived_at`. The `agent` field holds the resolved agent definition, `status` gives the current execution status, `stats` carries timing statistics, and `usage` reports cumulative token usage. Your code can therefore read details about the thread straight from the 200 response.